`/new-sdk-app` is the Agent SDK Development Plugin command, in anthropics/claude-plugins-official, that sets up a Claude Agent SDK application. Among its important notes, it tells Claude to use the user's preferred package manager, listing npm, yarn and pnpm for TypeScript and pip and poetry for Python. Another note says Claude should always check whether directories or files already exist before creating them.